When a call about Claude budgets fails, a shipping broker's home-grown HTTP client logs only the status code. The developer now wants help from support and has nothing that identifies the failed call. He is also unsure which headers his wrapper must set.

Every request to the Spend Limits API for Claude Enterprise must send the `anthropic-version` header. A hand-written request such as cURL passes it together with the Enterprise Admin API key in `x-api-key`. The SDK, under `client.beta.organization.spend_limits` in Python, and the `ant` CLI send `anthropic-version` automatically.

Error responses follow the standard Claude API error shape, so no special parser is needed for these endpoints. The response body includes a `request_id`, which is the value to quote when contacting support. His client should log that field from the body of each failed response.